The Settings tag of the Zoom Phone API includes four GET operations for porting and SIP data. Two concern ported numbers, one listing them and one getting details for an `orderId`. A third lists SIP groups, and a fourth lists BYOC SIP trunks. The endpoint inventory of the partner-built Zoom plugin in anthropics/knowledge-work-plugins records them as:

```
GET /phone/ported_numbers/orders             listPortedNumbers
GET /phone/ported_numbers/orders/{orderId}   getPortedNumbersDetails
GET /phone/sip_groups                        listSipGroups
GET /phone/sip_trunk/trunks                  listBYOCSIPTrunk
```